Marco maintains the build environment for a small game studio. He set up a dev container (an isolated Docker environment for a project) so that Claude Code could run hands-off on asset pipeline scripts. The session never starts, because the command line turns down his option for skipping approvals. His container logs in as root.

Root is the cause. The Claude Code CLI rejects `--dangerously-skip-permissions` when it is launched as root. A dev container meant for unattended operation therefore needs `remoteUser` set to a non-root account in `devcontainer.json`. If the container has an account named `node`, the setting looks like this:

```json
"remoteUser": "node"
```

Running as that non-root user, Marco can pass the flag. He should remember that it removes his chance to review tool calls before they run, and that Claude can still change any file in the bind-mounted workspace on his host.